**Strip, describe, close, filter, then maybe check**

A JSON schema can contain features that Claude structured outputs doesn't support and still be usable. Most Claude SDK helpers first drop the constraints that aren't supported, then note those constraints in the descriptions of the affected fields. Next they set `additionalProperties: false` on all objects, and after that they keep only the supported string formats. Whether the reply is finally tested against the schema as originally written depends on the helper: that happens only in one that validates responses. This process is called SDK transformation, and the Java SDK doesn't perform it.